Keiko, a desktop administrator, images new laptops that are set to sign in only through the company's own server. On a fresh machine she sees the coding tool contact Anthropic at launch, before anyone has logged in, and she wants first starts to be as quiet as later ones.

This is expected with Claude apps gateway. The Claude Code CLI disables its own usage analytics and error reporting while it is signed in to a gateway. Before the first sign-in, however, it still sends startup events to Anthropic, including on machines whose managed settings force gateway sign-in. Forcing the login method is therefore not enough. To keep those startup events off too, Keiko delivers `DISABLE_TELEMETRY` in the same client-side managed settings that force gateway sign-in. Those are the administrator-controlled settings deployed to the device itself.